A writing assistant that displays a draft while Claude is still generating it needs the response in increments, not as one finished block. The Claude Messages API supports this through streaming, the feature that lets output begin flowing before it is complete, which can significantly improve perceived responsiveness. The mechanism that carries those increments from the API to the application is server-sent events.